# Questions from an IT review of Claude Desktop extensions

A desktop extension is an installable package that runs a Model Context Protocol (MCP) server locally and gives Claude Desktop access to local resources and internal systems. These are answers to questions an IT team might raise before approving one.

**Do we need to open firewall rules or set up a VPN?**
No additional firewall rules or VPN configurations are required. Extensions work within your corporate network boundaries and rely on the user's existing authenticated context.

**Can an extension reach our on-premises systems?**
Yes. Desktop extensions connect to on-premises systems such as SAP, Oracle and custom applications, and they query private databases and APIs without VPN configuration.

**We already run MCP servers internally. Do extensions fit with that?**
Enterprises build desktop extensions as secure proxies to their internal MCP servers. The arrangement preserves a zero-trust architecture and leaves the organization in complete control of access, authentication and audit logs.

**Can Claude use our internal documentation?**
Opening internal documentation and knowledge bases to Claude is another purpose for which enterprises build extensions.

**Who decides which extensions employees get?**
Organization owners do. They control which desktop extensions users can access through the desktop extension allowlist, and they can upload custom extensions to the organization.

**How do updates reach users?**
The extension marketplace distributes updates directly.